Six kinds of trademark checking are not replaced by a first-pass triage: TESS search, state-registry search, common-law search, international search, watch-service check and design-mark search. A user who has run the triage should not treat it as standing in for any of them. The `clearance` skill, found in the ip-legal plugin of Anthropic's claude-for-legal repository, lists all six under what it does not do, since it produces a flag list and not a clearance opinion.